**Q: Gusto `update_payroll`: if someone needs five more hours, do I send 5 or the new total?**

Send the new total. According to the payroll-prep skill in Anthropic's small-business plugin, values sent to Gusto's `update_payroll` tool replace the existing values instead of adding to them. For that reason the skill tells Claude never to send a delta, meaning just the difference. Claude reads the current figure with `get_payroll`, computes the new total from it, shows the owner both numbers and then sends the total. The skill's own example is "give Maria five more hours": the owner first sees "40 → 45", and 45 is the value that goes to `update_payroll`.